**Shop Pay is connected. So what does an actual purchase through Claude Duet look like, start to finish?**

It starts with a plain request. Ask Claude Duet for what you need, such as "Order more shipping labels, same as last time." Claude Duet finds the item and asks you to approve the purchase. Click "Review in Shop Pay," then approve it. Claude Duet then pays with Shop Pay, Shopify's wallet, using a one-time card that is scoped to the amount you approved.

Some sites can block Claude Duet from paying, and in that case you may need to finish the purchase yourself. Shop Pay purchases are available only in Claude Duet, a research preview for Pro and Max plans in the US.